**Q: Do I have to activate the Rill skills myself each time, or do they kick in on their own?**

Both routes work. The skills in the Rill plugin, listed in the Claude marketplace for the Rill business intelligence platform, load automatically when you work on Rill project files. You can also invoke them directly with a prompt describing the task. The plugin's listing gives examples of this direct approach, including "Build a canvas dashboard summarizing sales by region" and "Add an incremental model that ingests data from S3". The plugin's separate MCP (Model Context Protocol) integration has its own condition: it requires a running Rill Developer server on `localhost:9009`.